Two time windows, 5 days and 90 days, help spot a bill that has arrived twice. The shorter one applies when vendor and total match, the invoice dates fall within 5 days of each other, and one copy lacks an invoice number. The longer one applies when the ledger shows that vendor and total staged or paid during the last 90 days. A match on vendor and invoice number needs no window and is "a duplicate, full stop." Any single test suffices for a flag in ap-processor, the skill in Anthropic's Small Business plugin that runs this check ahead of coding.